The **More actions** menu, shown as ⋯, holds two controls for adjusting risk detection after it is on in self-hosted Claude Managed Agents. Risk detection reviews the agents you have chosen and reports risks. **Select agents** changes which agents it reviews. **Turn off risk detection** stops the checks. Turning the feature off on the server as well is a separate change, made in the settings file.